An operations manager is asked to list which of his department's routines should be automated first, and he starts mapping every existing step. A colleague asks whether those steps are the right starting point at all. Charlie Flanagan, Chief AI Officer of Balyasny Asset Management (BAM), described the same shift in an Anthropic interview dated September 17, 2026. According to Flanagan, BAM used to build expert systems and teach people to automate the processes they already had. AI agents, which are systems that carry out multi-step work toward a result, changed the question. In his words: "Now we ask whether there is a better way to reach the outcome." Applied to the manager's list, BAM's question begins with the result each routine is meant to produce and treats the current process as open to replacement.